A volunteer board treasurer named Walt is asked to approve linking his land trust's donation account to an AI assistant. Before he says yes, he wants to know how much the assistant could see and do.

The listing for the Chariot plugin for Claude addresses this. It says the plugin works "with secure OAuth access scoped to exactly the data and actions you authorize." OAuth is the authorization method used for the connection to the Chariot account. The scope has two parts, data and actions, and by the listing's account the user's authorization sets both. The description of the access as secure is the listing's own claim. For Walt, the point to decide is which data and which actions the land trust will authorize when it connects its Chariot account.